Is an API key or a browser sign-in through the `ant` CLI the only way into the Claude API? No. Those two are the options that the Claude Platform quickstart walks through step by step, with CLI sign-in recommended for development on a local machine. A CI job, or a server with an identity provider, should use a different method called Workload Identity Federation. Claude Platform also supports authenticating with a further method named App Attest, which its Authentication documentation weighs against the other three.